File names are all that appear when Claude Code's Managed Agents security check finds something resembling a secret key in the current folder. You can skip that search by asking for it to be left out. The rest of the check covers the Claude Managed Agents (beta) side: once the security guide is fetched, the agent is read together with its recent sessions, its scheduled deployments, and the environments and vaults in use by them. This is the `managed-agents-secure` subcommand of the `claude-api` skill bundled with Claude Code.